`.http_response` is the attribute of an `APIResponse` that holds the underlying `httpx2.Response`, where `httpx2` is the HTTP library of the Anthropic Python SDK. An `APIResponse` comes back from `.with_raw_response` calls on the synchronous client. The async client returns an `AsyncAPIResponse` instead, and its `.parse()`, `.read()`, `.text()` and `.json()` methods must be awaited.

```python
from anthropic import Anthropic

client = Anthropic()

response = client.messages.with_raw_response.create(
    max_tokens=1024,
    messages=[{"role": "user", "content": "Hello, Claude"}],
    model="claude-opus-5-6",
)
print(response.http_response)
```